A property manager receives one contractor bill covering identical repairs at two flats and records it in Xero as two equal lines. He worries that the month-end check will call it a double charge. It should not. In Xero a split bill with several line items is one document, and its `line_item_cardinality` field, the number of lines on the document, is above 1.

The month-end-prep skill in Anthropic's Small Business plugin has a QuickBooks rule, "group by `TxnID` before comparing." For Xero that rule maps to "compare documents, never lines." Claude's duplicate scan sets one whole bill or invoice against another, so two lines on one bill are never a duplicate pair.